A spreadsheet for a construction-bid drafting tool lists US-only processing as free on Azure. The developer's reasoning is that there's no location field to send there, so there's nothing to charge for.

The first half is right. On Claude in Microsoft Foundry, the `inference_geo` request parameter is not applicable. Deployments hosted on Azure can instead use the US Data Zone Standard deployment type, which keeps inference within the United States.

The price is not the standard one, though. Azure-hosted deployments of the US Data Zone Standard type carry a 1.1x multiplier, the same one that the Claude API applies to US-only inference (`inference_geo: "us"`) on Claude 4.6 and later models. Usage that would cost $500 at the standard rate costs $550 on such a deployment, so the spreadsheet row needs a factor of 1.1.